**Tried rewriting my payload three times. Claude Platform on AWS keeps answering "Outbound web identity federation is disabled for your account". What's wrong with my request?**

The message is about your AWS account, so editing the payload won't clear it. This is the most common setup error on Claude Platform on AWS, and every request returns it until outbound web identity federation is turned on. That federation setting is an STS capability that the platform's gateway relies on. Enable it with the AWS CLI:

```bash
aws iam enable-outbound-web-identity-federation
```

The command is a one-time step for each AWS account. If you use Claude Platform on AWS from separate staging and production AWS accounts, run it once in each of them.